**Saved in the vault, never exercised**

A museum's weekly job pulls Claude cost figures every Sunday. On Tuesday the developer generated a new secret and saved it in the secrets manager, and he now wants to remove the old one, although the job hasn't run since.

The secret is an Admin API key, used by programs that manage or report on a Claude Console or Claude Enterprise organization. Replacing it has a middle step between creating the new key and deleting the old one: point the program at the new key and confirm that its calls succeed. He should run the job with the new value, sent as `Authorization: Bearer <credential>` or in the `x-api-key` header. If the key lacks a scope that an endpoint needs, the call fails with `403 Forbidden`, and the message names the scopes that the endpoint accepts. Deletion waits for successful calls.